A wedding-planning agent on the Claude API keeps losing its prompt cache during long sessions. Its developer lists what the harness changes while a couple is chatting: it rewrites the system prompt when the venue is confirmed, moves to a cheaper model to tidy the guest list, and adds catering tools when food comes up.

Each of those three mid-session changes invalidates the cache, and each has its own workaround:

- **Editing the system prompt:** append a `{"role": "system", ...}` message to `messages[]` instead. This needs a supporting model; on other models, use a `<system-reminder>` text block in the user turn.
- **Switching models:** spawn a subagent with the cheaper model for the guest list, and keep the main loop on one model.
- **Adding or removing tools:** use tool search, which appends the tool schemas that Claude discovers rather than swapping them, so the existing prefix is preserved.